**Cost per completed task**

Cost per completed task is the measure to use when choosing a Claude model or switching between models on Claude Platform; price per token is not the basis for the comparison. The same measure applies to upgrades. A newer model version can push cost per task up or down, so run it on your own tasks before switching. Most upgrades cost less per solved task in Anthropic's coding tests, but those results are internal and directional rather than guarantees.